**Will a slow server trip the Inference hooks breaker during shadow testing?**

*Our verdicts time out a lot. We're still in shadow mode.*

No. In shadow mode, where your AI security server returns verdicts but a deny blocks nothing, no error counts. Once Claude Enterprise Inference hooks are enforcing, four `webhook_error` types count toward the circuit breaker, which stops contacting your server after sustained failures:

- `DlpWebhookTimeoutError`: no verdict within the timeout you set.
- `DlpWebhookStatusError`: any HTTP status other than 200, such as a redirect.
- `DlpWebhookResponseError`: a 200 whose body isn't a valid verdict or is larger than 64 KiB.
- `DlpWebhookDisallowedAddressError`: the URL's host is a private or internal IP address, an IPv6 address, or `localhost`.

A hostname that resolves to such an address shows as a transport error instead.